**`auth.claude.com` and saved changes**

`auth.claude.com` is Anthropic's authorization server, which handles requests from OAuth apps in Linked billing, a Claude Platform beta feature. A change that you save to your app in the Claude Console can take a few minutes to reach it. Wait a few minutes after your last change before you link a customer.